# Code review: a Python summarizer for Claude Code Security activities

This Python function summarizes entries from the `data` array returned by the Compliance API endpoint `GET /v1/compliance/activities`.

```python
def summarize(a):
    t = a["type"]
    if t == "claude_code_security_scan_project_updated":
        return a["updated_fields"][0]
    if t == "claude_code_security_scan_project_visibility_updated":
        return a["access_level"]
    if t == "claude_code_security_vulnerability_fix_session_created":
        return (a["finding_id"], a["scan_project_id"])
    if t == "claude_code_security_scan_run_updated":
        return ("canonical scan", a["scan_id"])
```

**Project updates.** The `updated_fields` value is an optional array of strings naming the scan project settings that changed, such as `"scan_effort"`. It is empty unless `action` is `"settings_updated"`, so indexing `[0]` fails for a pause or an archive.

**Visibility.** The `access_level` field holds the level granted to organization members, `read_only` or `full`. It is only set when the project was shared.

**Fix sessions.** Both `finding_id` (the tagged ID of the finding the remediation session was created for) and `scan_project_id` (the tagged ID of the finding's scan project) are optional. Some events omit them, such as those recorded before the fields were introduced.

**Scan runs.** The label "canonical scan" is wrong. Here `scan_id` is the tagged ID of the scan the request named. For an archive or unarchive, that can be any scan in the run, not necessarily the canonical (`run_index=0`) one. For a resume, it is the paused scan.

The revised function reads optional fields defensively:

```python
def summarize(a):
    t = a.get("type")
    if t == "claude_code_security_scan_project_updated":
        if a["action"] == "settings_updated":
            return a.get("updated_fields") or []
        return a["action"]
    if t == "claude_code_security_scan_project_visibility_updated":
        return (a["action"], a.get("access_level"))
    if t == "claude_code_security_vulnerability_fix_session_created":
        return (a["scan_id"], a.get("finding_id"), a.get("scan_project_id"))
    if t == "claude_code_security_scan_run_updated":
        return ("named scan", a["scan_id"])
```